For a slide comparing AI models on circuit work, a consultant named Yuki needs results broken out by opponent rather than one overall number. A caption in Anthropic's December 12, 2025 article "Making Claude a better electrical engineer" gives two pairings. In blind head-to-head evaluations, electrical engineers at Diode Computers, a company that designs and manufactures custom circuit boards with AI, compared reference designs, the schematics showing what parts a chip needs. They preferred Claude Sonnet 4.5's designs over those from Opus 4 by 60% vs 40%. They preferred Claude Sonnet 4.5's designs over those from Sonnet 4 by 82% vs 18%. The margin over Sonnet 4 was the wider of the two, and Yuki attributes both figures to Anthropic's caption.